Installs keep failing in Arjun's Claude Code project because the packages live in his company's private registry, and the token for it exists only on his laptop. He has been rewriting the project instructions in the hope of fixing it.

The thing to change is the cloud environment, not the project. In Claude Code Projects (public beta), each new cloud thread, the cloud session that runs a task, starts in the project's cloud environment. When threads need an internal API, a private package registry, or a token that the user's machine normally holds, three parts of the environment are relevant: network access sets which domains are reachable, network secrets are added to the threads' requests, and setup scripts install software before Claude starts.

Arjun allows the registry's domain under network access and adds the token as a network secret.